**Q: I'm new to this and not great with search filters. With the ALL Accor plugin in Claude, can I just type what I'm after in ordinary words, and where does the booking happen?**

Yes, ordinary wording is how the plugin is meant to be used. The ALL Accor listing in the Claude marketplace invites users to "ask anything" and gives two sample requests: "romantic spa hotel in Paris" and "budget stay tonight under €150". The first describes a mood, an amenity and a city, while the second sets a date and a price ceiling. The listing says you can also compare options and explore the surroundings. As for the reservation, it says that booking takes place on ALL.com.